# Worked example: write access for three assistants only

A company uses the remote Microsoft 365 connector, hosted by Anthropic, with Claude Desktop on 3P. All staff should read through it, and three executive assistants should also have `Mail.Send` and `Calendars.ReadWrite`. Dana, who holds the Cloud Application Administrator role in Microsoft Entra (the minimum for this task), sets it up.

**Baseline.** On the connector's enterprise app, **M365 MCP Server for Claude**, Dana leaves the read scopes approved for the tenant and revokes every write scope.

**Grants.** She runs Microsoft's "Grant consent on behalf of a single user" procedure once per assistant:

| Input | Value |
| - | - |
| Client application | `07c030f6-5743-41b7-ba00-0a6e85f37c17` |
| Resource | Microsoft Graph |
| Permissions | `Mail.Send`, `Calendars.ReadWrite` |

One assistant already appears on the app's **User consent** tab. Microsoft's script assumes there is no existing grant and creates a fresh one, so Dana updates that assistant's grant instead.

**Why not a group?** A grant covers exactly one user and cannot point at a group. Dana scripts the changes: a new assistant gets a grant created, and a departing one has theirs deleted with Microsoft Graph or PowerShell.

**A failure later.** An assistant's write action fails because their grant lacks the scope it needs, and the permission error points to admin consent. Dana adds the missing scope to that one grant. The admin consent link and the **Grant admin consent for {your organization}** button would approve the write scopes for all users.

**A new permission.** When Anthropic adds a permission and Dana approves it by tenant-wide consent, she revokes the tenant's write scopes again afterward.